**Where can I confirm that a failed federation exchange was a replay? I suspect our job sends an identity token twice, but I'd like evidence before changing code.**

Open the authentication history page in the Claude Console at `platform.claude.com/keys/workload-identity?tab=history`. When Workload Identity Federation rejects an exchange because the JWT had already been traded for an Anthropic access token, the failure shows there with the reason `jti_reused`. That reason applies to identity tokens carrying a `jti` claim, which are single-use by default. If you find it, look for one of three causes: a retry loop resending a cached JWT, an SDK refresh that reread an unrotated `ANTHROPIC_IDENTITY_TOKEN_FILE`, or a restarted process presenting a token it had exchanged earlier.